The IBISWorld plugin, according to its listing in the Claude marketplace, turns Claude into a personal industry analyst. The listing attributes that ability to the data behind the plugin: IBISWorld's coverage of thousands of industries and 10 million data points. In the listing's own words, the invitation is to "Turn Claude into your personal industry analyst".